**Calling Delete a Vault with curl on the Claude API**

Delete a Vault is a beta Claude API endpoint that can be called from a shell with curl. The command puts the vault's ID from `$VAULT_ID` in the URL, sets the method to `DELETE`, sends the version and beta headers, and passes the Anthropic API key from `$ANTHROPIC_API_KEY` as a bearer token:

```bash
curl https://api.anthropic.com/v1/vaults/$VAULT_ID \
    -X DELETE \
    -H 'anthropic-version: 2026-10-21' \
    -H 'anthropic-beta: managed-agents-2026-04-01' \
    -H "Authorization: Bearer $ANTHROPIC_API_KEY"
```